Fable, running a dynamic workflow (Claude orchestrating many subagents), cut the continuous integration (CI) time of Boris Cherny's team "from, I think, 18 minute P50 to 6 minute P50," where P50 is the median. Cherny, creator of Claude Code, said on the Ramp episode of Office Hours that it got there through repeated profiling and one optimization after another. Once code landed, it used a routine to schedule itself to run a day later and collect real production data. It repeated this for days, then showed him a chart when it was done.